Anthropic's ad-manager skill, in the Small Business plugin, warns against reporting a single ROI (return on investment) number as fact. Owners ask for "the exact ROI of every campaign," but the skill holds that no such number exists, because the ad platform and the CRM (the business's customer relationship management system) measure different things and always disagree. It calls a single confident figure fiction and points out that owners take these numbers to lenders and partners.